Wholesale orders at a craft brewery are placed by agents that log in to distributor portals. The brewery's engineer already manages other passwords in Azure Key Vault and wants the agents' logins kept there as well.

Self-hosted Claude Managed Agents offers this through its optional secret manager feature, which the hosted service lacks. With it, the server stores the secrets of new vault credentials in your own secret manager instead of its database.

Removal works differently as a result. On the hosted service, archiving a vault or credential purges its secrets. In Azure Key Vault and AWS Secrets Manager, a deleted secret can be recovered until its recovery period ends. Also, if deletion in the secret manager fails, the archive or delete request still succeeds, so check the server's log.